**If I get a workspace's retention setting backwards, the Claude API will throw an error, right?**

It won't. A wrong retention setting returns no error, so someone has to look. Have an organization admin open the Data retention page in the Claude Console at https://platform.claude.com/data-controls/retention, and select each workspace from the dropdown menu at the top if the page shows one. The workspace for end customers who aren't eligible for zero data retention (ZDR) must have standard (30-day) retention. The workspace for ZDR-eligible end customers must not have it. Do this before moving eligible traffic on the Claude API, Claude Platform on AWS, or Claude Models on Google Cloud (Anthropic managed).